Rosa runs a small catering business and has a chat assistant for her inbox. It keeps telling her what she ought to do, but she still has to go and do every step by hand. Her nephew, who built it, wants each suggestion to become something she can run with one click.

The email-agent demo in Anthropic's claude-agent-sdk-demos repository describes this pattern as actions, which are specific operations a user triggers from the chat. Its Actions Specification (v2), written in TypeScript, gives each action a five-step lifecycle. First the chat agent creates an action instance, which is a template filled in with precise parameters. The frontend then renders it as a button, and the user clicks it. The backend executes the action, and finally the result is displayed as a new message in the chat.